**Decision guide: missing inputs in trade-study-report**

The `trade-study-report` skill in Anthropic's Claude for Manufacturing plugin turns a trade study matrix (criteria, weights, options and scores) into a ranked comparison and a decision memo. It gives Claude a specific instruction for each input that might be absent.

**Do any options have analysis results?**

- *None of them do.* Claude is to run the comparison on judgment alone and say so throughout. Every score has to read as judgment-based, and none may be presented as analysis-based.
- *Only some do.* Claude is to score what has been analyzed and report the gap for each unanalyzed option. It must never impute a score, meaning it never fills the hole with an assumed value.

**Is cost available from the ERP, the plant's enterprise resource planning system?**

- *No.* Cost is not left unscored. Claude is to price from a supplied estimate or a document and give the source of the figure.

**Is the plant's own memo template on file?**

- *No, but prior trade studies exist.* Claude follows their format.
- *No, and prior trade studies are unavailable too.* Claude uses a neutral memo structure and says that the plant's own format was not available.
- *In either case,* Claude says which format it used. The skill's stated reason is that the gaps list from the plugin's `onboarding` skill, which records what is still missing after setup, promises exactly this degradation.

Cost and analysis are handled differently. A missing ERP figure is replaced by another sourced figure, while an unanalyzed option among analyzed ones is reported as a gap.